**`system.message` compared with the `system` field**

`system.message` is an event sent to a Claude Managed Agents session (beta) to append guidance at the system level after the session has started. It does not rewrite the agent's configured `system` field, which holds the same value from the creation of the session to its end. The event adds to the guidance, whereas the field stays as it was. Support depends on the model: `system.message` works only on models that support it.